A Python back end powers a video captioning service, and a studio has asked to pay for its Claude usage directly. Before the studio can approve anything, the service needs a record that stands for it. In Linked billing (beta on the Claude API), that record is a user profile, held in the developer's own organization.

The Anthropic Python SDK creates one as follows:

```python
client = anthropic.Anthropic()

profile = client.user_profiles.create(
    name="Example Customer Inc.",
    external_user_details={"reference_id": "cust_2abc3def"},
)

print(profile.id)
```

`name` holds the customer's name. The developer's own ID for the customer goes in `reference_id`, nested inside `external_user_details`. The response carries the profile's `id`, read as `profile.id`, with a value such as `uprof_01HV9Z`. The captioning service saves that ID on the studio's record, since requests that bill the studio carry it.